Architects' portfolio sites look best on a very large viewport, so a design-awards shortlisting agent captures them that way and expects the API to shrink anything too big. The request is rejected.

The API never downscales images returned to the browser use tool (`browser_toolset_20260801`). A `screenshot` or `zoom` image is refused if it exceeds the model's image size limits, or the stricter per-image limit that starts once a request holds more than 20 images.

The executor, the application code running the browser, resizes each image before returning it. Claude then reports positions in the smaller picture, so the executor applies the inverse factor before it acts. In Python:

```python
FACTOR = 0.5  # screenshots are shrunk by this before returning

def to_browser_point(target):
    return round(target["x"] / FACTOR), round(target["y"] / FACTOR)
```

With this factor, a click at 400, 250 is dispatched at 800, 500.